Reconciling Google Display & Video 360 (DV360) performance with Floodlight, Campaign Manager 360, commerce or analytics reports is a task that the Display & Video 360 Skills - Automations.app plugin assigns to one of its skills. In the plugin's Claude marketplace listing, the skill described as doing this reconciliation is `dv360-attribution-reconciliation`.